Expected timing is attached to each catalyst needed for the upside outcome, and a likelihood percentage to each trigger of the downside outcome, as these template lines show:

```
1. [Specific catalyst] - Expected timing: [date/quarter]
1. [Specific risk event] - Likelihood: [%]
```

The first comes from the bull case and the second from the bear case, while the base case argues why it is most likely and uses a weighted average for its target. Key metrics in a table, probability-weighted outcomes, risk/reward and path dependency go in the Scenario Comparison. All of these are templates from Task 5 of the initiating-coverage skill in anthropics/financial-services.